Claude Code's additional LLM gateway settings cover cases beyond the base URL and the credential. An LLM gateway is a proxy that an organization runs between Claude Code and the model provider. The extra settings are custom headers (`ANTHROPIC_CUSTOM_HEADERS`), gateway model discovery (`CLAUDE_CODE_ENABLE_GATEWAY_MODEL_DISCOVERY`), a credential-fetching command (`apiKeyHelper`), and a switch for background requests (`CLAUDE_CODE_DISABLE_NONESSENTIAL_TRAFFIC`). Set one only when your administrator's instructions, your network's egress rules, or gateway troubleshooting call for it.